**Group-based rules with Google sign-in on a Claude apps gateway**

Google's OpenID Connect id_token says nothing about groups, which leaves a Claude apps gateway with no claim to test against `oidc.allowed_groups` or `managed.policies.match.groups`. The gateway can fill that gap by asking the Google Workspace Admin SDK Directory API which groups the signed-in person belongs to. The answer is a set of group email addresses, and those addresses are what you write in both settings. This lookup is configured by the `oidc.google_groups` block in `gateway.yaml`.